A team testing its code-review bot saves real conversations from two separate, unlinked Claude accounts, one for each product line. Every night a job resends all of them through a third, unlinked test account. The bot now runs on Claude Haiku 5.5, and the saved turns include `thinking` blocks, the parts of a response that hold the model's thinking.

This setup collides with an account rule: thinking blocks from Claude Haiku 5.5 work only in the account that produced them, or in one linked to it. The fix is to replay each stored conversation through the account that produced it. In practice, the team can record the originating account next to every saved conversation and have the nightly job route by that record. Conversations from the first product line go back through the first account, and those from the second go through the second.